**An archivist counting her collection**

Beatrix is gathering a local history collection for ongoing research with Claude. She has 1,800 scanned PDFs and photographs, a few hundred notes she intends to paste in as text, and several hundred documents kept in Google Drive. Adding everything up, she fears she has too many items for one project.

A classic project in Claude holds up to 2000 files that are stored in their original format, such as PDFs and images. Three kinds of material fall outside that count: pasted text, files converted to text, and files synced from Google Drive or GitHub.

Only her 1,800 scans and photos count, which leaves room for 200 more. She may still reach the project's content limit, shown in its capacity bar, first. The new version of projects has different limits.